**Wrike plugin for Claude: custom type, custom field and workflow searches**

The Wrike plugin for Claude includes three search tools for looking up custom item types, item custom fields and workflows, in that order:

```
search_customitemtypes
search_item_customfields
search_workflows
```

The spelling varies between them: `customitemtypes` is written as a single word, while the second name separates `item` from `customfields` with an underscore. All three are on the plugin's Claude marketplace listing.